Every night Samir submits thousands of product descriptions to Claude as a Message Batch. In his tracing tool, the records for the individual requests hang under nothing, and a chart grouped by user leaves them out. He wonders whether his setup is broken.

This is the expected shape. When the Claude API processes a request in a Message Batch, it emits an OpenTelemetry span named `anthropic.messages.create`, much like the API's span for an ordinary Messages request, but with no parent.

The batch version also lacks several attributes:

- `user.id`
- `anthropic.request.service_tier`
- the request span attributes, other than `error.type`

Samir stops grouping batch spans by `user.id`. Because `error.type` remains, he can still use it to examine failures, and `anthropic.message.batch.id` tells him which batch a span belongs to.